**Q: We already have a long agentic eval for our Claude API app. Surely that covers our one-shot question endpoint too, since multi-step is the harder setting?**

No, the gap runs both ways. A single-turn eval misses effects that appear only in long multi-turn or agentic settings, and a multi-turn or agentic eval likewise fails to capture effects that show up in single-turn use. Neither one stands in for the other.

Interaction shape, meaning whether the exchange is one request, a long conversation or an agent loop, should match production. For a one-shot endpoint, test single-turn cases. If the shape of your eval differs from what ships, state that when you report the scores.